ads-readiness-audit, a skill in OpenAI Ads Optimizer by Automations.app, assesses four things for ChatGPT Ads: eligibility, setup, billing readiness and the dependencies of a campaign launch. It carries out this assessment without account changes, so the advertising account is left as it was. The plugin is listed in the Claude marketplace and is not endorsed by OpenAI.